# Case study: a Converse integration meets Resumable Messages

A team generates long reports with claude-opus-4-8 on Amazon Bedrock (bedrock-runtime), calling the model through Converse without streaming. They want Resumable Messages, the Claude Platform feature that lets a request pause and the turn be resumed, and they check four things.

**The model.** claude-opus-4-8 is supported. So are claude-opus-5, claude-opus-5-5, claude-opus-5-6, claude-sonnet-5, claude-sonnet-5-5, claude-sonnet-5-6, claude-haiku-5-5, claude-fable-5, claude-fable-5-1, claude-fable-5-2, claude-mythos-5, claude-mythos-5-1 and claude-mythos-5-2. No model change is needed.

**The API operation.** Here the plan hits an obstacle. On bedrock-runtime, Resumable Messages works through InvokeModel only, and Converse is excluded, so the report job has to move to InvokeModel. The team also notes that the feature isn't available in AWS GovCloud, on bedrock-runtime or on Amazon Bedrock. If they preferred another route, the beta is also offered on the Claude API, Claude Platform on AWS, Microsoft Foundry, and Claude Models on Google Cloud in both its Anthropic managed and Google managed forms.

**Streaming.** One engineer assumes that the job must be rewritten to stream. That is unnecessary, because a request that enables Resumable Messages can pause with streaming or without it.

**Status and terms.** The feature is in beta on every platform that offers it, and its beta header is `resumption-2026-10-08`. As a beta, it is provided under the customer's agreement with Anthropic, such as the Commercial Terms of Service, together with the Beta Services section of the Service Specific Terms.

The resulting plan keeps the model and the non-streamed requests, and switches the call from Converse to InvokeModel outside GovCloud.